Receipts is a Claude Code plugin that mines a user's session transcripts and git history to produce a personal impact report. Its marketplace listing states that "mining is local" and that only a small aggregate summary is sent to write the report. The listing describes the contents of that summary as counts and project names.